**Q: In the single-agent-loop-kit, I understand that testing a fold without its skill costs money but shouldn't need a code change. Correct?**

Correct on both points. When a subagent is folded into the main agent as a skill and tools, Anthropic's single-agent-loop-kit has you rerun that domain's tasks with the skill removed, to see whether the skill matters. That check is a paid run, so it is included when the size of the fold is first stated to the person. To avoid editing code, the check uses a switch that hides the skill. The kit's `templates/skill_loader.py`, which shows how to load skills on demand, has one.